With an hour before a client call, a wealth advisor wants a single cell that says whether a large model is sound, and a path to follow if it is not.

The 3-statement-model skill from the model-builder plugin in Anthropic's financial-services repository aggregates the status of every check section into one master check. It shows "✓ ALL CHECKS PASS" if all sections pass and "✗ ERRORS DETECTED - REVIEW BELOW" if any section fails, so one failure is enough to change it.

When the master status shows errors, the skill's debug workflow has five steps:

1. Scroll to find the red-highlighted sections.
2. Identify which check category has failures.
3. Navigate to the source tab to investigate.
4. Fix the underlying issue.
5. Return to the Checks tab to verify resolution.